The `--await-initialize` flag of Claude Code was refused in two combinations as of version 2.1.326 (November 16, 2026): with `--bg` and with `--worktree --tmux`. Neither of those ever read the initialize request. Previously, Claude Code accepted the combinations and started without the fields that the initialize request carries. The refused pairings were:

```
--await-initialize --bg
--await-initialize --worktree --tmux
```